Bubble's AI app generator is a Claude-powered tool that created full working apps from prompts. The no-code platform's team built it after starting with a page generator. Anthropic's Bubble case study reports immediate results from the launch: the first-week activation rate doubled, and twice as many users were still active at the end of their first month.